After her helper agents finish their research, Mei's refund agent at a travel agency makes a last call that still carries the whole policy handbook and every lookup tool. She wants that deciding step to be small.

On the Claude API, she can use a short-context orchestrator, meaning the single call that reads the helpers' findings and decides. In the claims agent of the Claude Cookbook's "Cost Optimization on the Claude API" (August 9, 2026), the Sonnet orchestrator had no underwriting manual. Its system prompt was a condensed rule card, and its user message held the claim summary plus the Haiku subagents' findings. Its tools were limited to terminal actions, the ones that end a case, such as `approve_claim` and `refer_to_siu`. The card closed with "Take exactly one action via the tools provided."

Mei should test her condensed rules, since the Cookbook's card omitted an exception and one claim was wrongly denied.